**Q: What did Anthropic announce for Claude connectors on June 18, 2026?**

Anthropic announced enterprise-managed authorization for MCP connectors on June 18, 2026. MCP is the Model Context Protocol, and connectors give Claude context from the tools a team already uses. The feature lets admins provision those connectors for their whole organization through their identity provider (IdP), and Okta was the first identity provider supported. Authorization is configured centrally by the organization, so users get connector access automatically the first time they log in.